**Q: Added `entra_scope` to our Claude for Office manifest. The bootstrap handler should still check `aud` against the client GUID, correct?**

Not correct. Once `entra_scope` is set in the add-in manifest, the Bearer token sent to the bootstrap endpoint (the admin-hosted handler for per-user config) is an access token rather than an ID token, and two checks are affected.

First, `aud` must equal your API's Application ID URI, in the form `api://<guid>`, not the client GUID. Second, `scp` must contain the scope or scopes that you defined. When `entra_scope` names more than one scope, `scp` is a space-delimited list.

The checks on `iss`, `exp` and `oid`, along with signature verification, stay the same as for an ID token.